**What else can tell us that a customer's bucket or key has stopped working, apart from an inbox nobody watches on weekends?**

Platforms offering Enterprise Frontier Safeguards (EFS) shouldn't count on Anthropic's email alone, and there are two additional signals. Ask each customer who holds their own bucket to check that new objects keep arriving in it. On Claude Platform, you can also subscribe to encryption key events and to customer-owned storage events.

Once you learn that a key was revoked or disabled, or that a bucket failed its daily check, tell the customer who holds it so they can repair it in their cloud account. Recovery has no platform-specific procedure: it works the same way as for any failed key or failed bucket.